A support chat need not show a waiting screen while its older messages are being condensed. The application goes on sending each new turn with the complete, unshortened history and changes nothing it has sent before. Meanwhile a separate request carrying `"compaction": {"type": "summarize"}` runs on the Claude API. This concurrent pattern is supported by on-demand compaction, which is in beta under the header value `compact-2026-09-04`.